A data analyst who joined a nonprofit last week has no map of what kinds of records its CRM holds, and he also wants a quick way back to the records he opened earlier. The Salesforce REST API reference in the salesforce plugin of Anthropic's claude-tag-plugins repository covers both needs. `GET /sobjects` is the global describe: it returns the names, labels and flags of all sObjects, the object types such as Account and Opportunity. `GET /recent` returns the recently viewed records of the authenticated user, meaning the user whose access token made the request, and it accepts a `limit` parameter. Both paths are relative to `${SALESFORCE_INSTANCE_URL}/services/data/vXX.0/`.

```
GET /sobjects
GET /recent?limit=10
```